Teams reaching Claude through Claude Platform on AWS, through Claude Models on Google Cloud (Anthropic managed), through Microsoft Foundry deployments hosted on Anthropic, or directly through the Claude API can all use Skills at stable status. One gap exists on Foundry, where the endpoint for downloading a skill version is unsupported. The feature in question is Agent Skills, which packages instructions, scripts, and resources for Claude.